**Q: We already have ordinary search covered, but my boss keeps asking why AI assistants never mention us. Does the Revnu connector for Claude do anything about that, or is it only classic SEO?**

It covers more than classic SEO. Through the Revnu connector, Claude can delegate SEO (search engine optimization) and content marketing to Revnu, an AI growth agent, and it can also delegate AEO and GEO. Revnu's Claude marketplace listing describes the purpose of AEO and GEO as getting a business cited in ChatGPT, Claude and Google AI answers, and its tagline names "AI search" alongside SEO. Anything Revnu prepares for publishing goes to the user's review queue first.